"Can I just upload another one?" asks a developer at a greenhouse supplier. She wants Claude to query a seed-inventory server, she supplied the company's own certificate authority (CA), and the install stopped with `the CA that you supply is not usable`.

That message comes from the setup component of an MCP tunnel in Claude Enterprise, and the rest of the line names the requirement that the CA missed. On Helm, with the install name `mcp-tunnel`, she reads it with:

```bash
kubectl -n mcp-tunnel logs job/mcp-tunnel-setup
```

Her job is to meet that requirement. If doing so takes a new CA, the order matters, because a tunnel holds two CAs at most. When no install uses the refused CA, an Owner (Owner or Primary Owner) revokes it first, and the new CA is added afterward. Revoking a CA that an install still uses makes that install's requests fail immediately.